A platform engineer at a game studio sends all model traffic through an internal gateway. The gateway expects a token in an HTTP header, and the token expires quickly. A value written once into a configuration file would soon be stale, so he needs Claude Code to get the header from a command.

Claude Code 2.1.341 added a setting for this case, named `customHeadersHelper`. It is a setting for a command that adds HTTP headers to model requests, and the changelog describes it as meant for gateways that need a short-lived token.

He makes sure the studio's developers run Claude Code 2.1.341 or later, then sets `customHeadersHelper` to the command that supplies the gateway's header. The headers from that command are added to the requests that Claude Code sends to the model.